**Reconciling token counts between logs and traces**

Mei-Ling checks Claude Code usage by comparing her log store with her trace backend. For one request she finds several log entries but a single trace record, and the record's token count matches none of the entries alone.

This is expected from Claude Code v2.1.349. In tracing (beta), the `claude_code.llm_request` span stands for one request, however many attempts it took. When Claude Code logs several `api_request` events for that request's attempts, each token count on the span is the sum across those events.

To reconcile the two, Mei-Ling adds up the token counts from all the `api_request` events for that request's attempts and compares the totals with span attributes such as `input_tokens` and `output_tokens`. She applies this rule only to data from machines on v2.1.349 or later.